An operations engineer at a manufacturer arrives to find that an automated workflow failed overnight. She needs to learn what went wrong, and she would welcome a suggested repair, provided a person gets to check it first.

Tines 3B, the enterprise AI platform powered by Claude, offers tools for both needs under the goal of keeping software running reliably. Execution history lets teams investigate failures, so she would start there. Two named features, Autofix and Autotune, then propose repairs and improvements for review. The word "propose" matters to her: their output is put forward for review. Tines 3B also keeps proposed changes separate from production until they are reviewed and approved.